**`inference_hooks_circuit_breaker_tripped`**

`inference_hooks_circuit_breaker_tripped` appears in the Claude Compliance API activity feed (`GET /v1/compliance/activities`) when an organization's Inference hooks circuit breaker trips automatically. Inference hooks inspection calls the organization's own endpoint for an allow or deny answer. Once those calls cross a failure threshold, inspection is suspended to protect live traffic. During the tripped state, the organization's failure handling setting decides what happens to requests: fail open lets them through uninspected, and fail closed rejects them. No per-request Inference hooks activities are recorded while the breaker is tripped.